Ingrid's integration adds labels for Claude projects and logs only the HTTP status on failure. Her logs are full of `400` entries that don't say what went wrong.

The Add Project Tag Value endpoint of the Claude Admin API (beta, for eligible Claude Enterprise organizations) puts a specific code in `error.details.error_code` of the response body. Reading that field separates failures that share a status:

| `error_code` | HTTP status |
|---|---|
| `cmek_key_disabled` | 400 |
| `invalid_tag_value` | 400 |
| `tag_key_archived` | 400 |
| `tag_key_not_list` | 400 |
| `too_many_listed_tag_values` | 400 |
| `sandbox_egress_restricted` | 403 |

Five of the six codes arrive as `400`, which is why her logs were ambiguous. Ingrid now logs the code and branches on it, for instance flagging malformed text on `invalid_tag_value`. She keeps a fallback branch too, since the endpoint can also return the general HTTP errors.